Two days remain before a game jam deadline, and a college student has a playable RPG Maker MZ entry that only he has tested. He suspects there are mistakes he has not stumbled on yet, and he wants both a list of them and instructions he can follow with the editor open.

The command for this job is `/bug-hunt`, part of the RPG Maker Helper plugin by oasis-b in the Claude marketplace. After adding the plugin to Claude, he runs:

```
/bug-hunt
```

This command finds bugs in the RPG Maker project and explains how to fix each one in the editor. The second half matters because RPG Maker Helper is read only: Claude describes the fixes, and the student applies them himself. The plugin works with RPG Maker MV and MZ projects and uses the words of the editor in its explanations.